# Code review: a verification runbook for a VM runner

A colleague drafted a runbook for checking a Claude Code self-hosted runner on a Linux VM against its self-hosted Agent Proxy (public beta). It used `egress-check.sh`, the Bash script that tests the runner egress rule.

```bash
# 1. stop the proxy, start a session, look for errors
# 2. test the egress rule
sudo bash -s < egress-check.sh
# 3. confirm decode-token prints claims
claude self-hosted-runner decode-token
```

**Step 2 only performs the control run.** Root is let through the rule. The run under the rule on the throwaway VM needs the runner unit's settings:

```bash
sudo systemd-run --quiet --pipe --wait -p User=claude -p NoNewPrivileges=yes -p CapabilityBoundingSet= -p 'RestrictAddressFamilies=AF_UNIX AF_INET AF_INET6 AF_NETLINK' -p 'SystemCallFilter=~@keyring io_uring_setup io_uring_enter io_uring_register' -p SystemCallErrorNumber=EPERM -p SystemCallArchitectures=native -p TemporaryFileSystem=/run:ro -p PrivateTmp=yes bash -s < egress-check.sh
```

**Step 3 expects the wrong output.** For a runner that registers through the proxy, the command should answer `this is a proxy session token` in place of claims. The runbook should also say to run it in a session with no repository.

**Step 1 belongs at the end.** An outage can interrupt running sessions, so stop the proxy last and only while no other runner uses it. Skip the step on runners that set `SELF_HOSTED_RUNNER_SKIP_AGENT_PROXY_CHECK=1`. "Look for errors" is also too vague. After starting a session at claude.ai/code in the self-hosted environment, the check passes when the session doesn't start and the runner's log or the session's error contains `the self-hosted agent proxy at`. This command searches for it:

```bash
sudo journalctl -u claude-runner --since '5 minutes ago' | grep 'the self-hosted agent proxy at'
```

**Missing step.** Start the proxy again afterward.